# Where computer use data lives and what it costs

Claude's computer use tool divides its work between two parties. Claude decides on actions, and the developer's application carries them out. That division explains both its data handling and its bill.

## Storage

The application's environment captures and stores every screenshot, mouse action, keyboard input, and file in a session; Anthropic does not store them. Because the developer controls where and how this data is kept, computer use is eligible for zero data retention (ZDR). Screenshots and action requests still pass through Anthropic, which processes them in real time as part of the API call. Retention for those requests falls under the API and data retention policy.

## Fixed tokens

Standard tool use pricing applies, and the declaration itself costs input tokens.

| Version | Overhead |
| --- | --- |
| `computer_toolset_20260801`, default members | About 4,500 tokens (member definitions and the tool use system prompt) |
| `computer_20251124`, `computer_20250124` (both beta) | 466–499 system prompt tokens, plus about 735 per tool definition (measured with `computer_20250124`) |

The toolset figure is about 4,590 on Claude Sonnet 5 and about 4,520 on other supported models. Turning off the `zoom` member removes about 410 tokens:

```json
{
  "type": "computer_toolset_20260801",
  "configs": {
    "zoom": { "enabled": false }
  }
}
```

## Variable tokens

Screenshot and zoom images sent back in tool results are billed as image input. Other tool execution results returned to Claude consume tokens too, and bash or text editor tools in the same request bring their own costs. The token counting endpoint gives an estimate before a request is sent, and the response's `usage` gives the exact count afterward.